**Q: I want to stop clicking through settings pages and manage our Claude organization with scripts. Where do I begin?**

There are two steps, in order. First, get a credential: an Admin API key or token, which is what lets a program manage the organization. Second, use the API that fits the job:

- Admin API: members, workspaces and Developer API keys in a Claude Console organization, or members and groups in Claude Enterprise.
- Usage and Cost Analytics API: token usage and cost.
- Analytics APIs: Claude Code use, or how people use Claude in Claude Enterprise.
- Compliance API: activity records, plus chats and files in Claude Enterprise.

A script that reports spend, for example, needs the credential first and then the Usage and Cost Analytics API.